**Q: What are the stages of `/pdf-viewer:annotate`, start to finish?**

The default, AI-driven workflow of `/pdf-viewer:annotate`, a command in the PDF Viewer plugin from Anthropic's anthropics/knowledge-work-plugins repository, has seven steps in this order:

1. **Open** the PDF in the viewer.
2. **Understand** the content by reading its text.
3. **Propose** the planned annotations to the user.
4. **Apply** them once the user approves.
5. **Review** the result with a screenshot and ask for edits.
6. **Iterate** by moving to the next section and repeating.
7. **Finish** with a reminder that the annotated PDF can be downloaded from the viewer toolbar.

These seven steps describe the default. When the user gives explicit instructions, the command's manual mode skips the proposal step.